"Try It Out" lessons appear four times in the Claude Academy course "AI Capabilities and Limitations", once for each core topic. Every one comes directly after a lesson that carries the topic's own name. The four are "Try It Out: Next Token Prediction", "Try It Out: Knowledge", "Try It Out: Working Memory" and "Try It Out: Steerability".